Literature Integration Point 1 belongs to Phase 2 (Ideation) of the complete workflow in the scientific-problem-selection skill of Anthropic's Bio-Research plugin. It searches PubMed for precedents and adjacent work, assesses how general the problem is, identifies methodological advances and determines the level of competition. Phase 2 then ends at a checkpoint: "Do you have a clear, specific idea that excites you?" If the answer is no, the user iterates on the intuition pumps of Skill 1.